# Troubleshooting: MCP tool search behind an LLM gateway in Claude Code

**Applies to:** Claude Code sessions in which `ANTHROPIC_BASE_URL` points to an LLM gateway and MCP (Model Context Protocol) servers are connected. Tool search is the feature that defers MCP tool definitions until Claude needs them.

## Symptom: requests include `defer_loading` and `tool_reference` after an update

**Cause.** Tool search is on by default behind a gateway, so MCP tools are deferred and requests carry `defer_loading` tool fields and `tool_reference` blocks. Versions before v2.1.304 left it off behind a gateway unless `ENABLE_TOOL_SEARCH` was `true`, `auto`, or `auto:N`.

**Fix.** Have the gateway forward those fields and blocks together with the `anthropic-beta` header, which is what Claude Code expects of it.

## Symptom: the gateway logs a `400` or `422`, yet the session shows no error

**Cause.** From v2.1.305, Claude Code can resend a request without tool search after either status. A successful retry is silent, and MCP tools load upfront instead.

**Fix.** Nothing is required of you. Expect the rejection to recur, because Claude Code attempts tool search again later, and that attempt costs another rejected request.

## Symptom: `defer_loading` appears even though `ToolSearch` is denied

The configuration in question looks like this:

```json
{
  "permissions": {
    "deny": ["ToolSearch"]
  }
}
```

**Cause.** Denying the `ToolSearch` tool, or leaving it out of `--tools`, makes MCP tools load upfront. A request can nevertheless include a placeholder `defer_loading` entry, so a gateway that refuses the field may still reject the request.

**Fix.** Treat it like the first symptom and check that the gateway passes `defer_loading` through.